**One request or two when the job finishes during a wait?**

*Async tools, Messages API. Claude's `wait` call is pending and my tests are done. Answer `wait` first, then send the outcome in a further round trip?*

A single `user` message can carry both blocks. Put in the answer to `wait` and the late final result, which is the delayed `tool_result` that ends the slow call:

```json
{ "role": "user", "content": [
  { "type": "tool_result", "tool_use_id": "toolu_02", "content": "A result arrived." },
  { "type": "tool_result", "tool_use_id": "toolu_01", "content": "227 passed, 1 failed: test_login" }
] }
```

In this `run_tests` exchange, the `wait` result (`toolu_02`) is first and the test outcome (`toolu_01`) follows, so the whole conversation takes three requests. The feature needs Claude Opus 4.8 or newer.